After connecting the company's AWS key to Claude, the developer of an invoice-sorting tool looks through AWS CloudTrail and finds four access-denied errors. She runs the key check in Claude again, four more appear, and she begins to suspect a broken policy.

These entries are expected with customer-managed encryption keys (CMEK) on AWS KMS. Each check of the key in Claude adds four access-denied errors to CloudTrail, so two checks account for eight. They can be filtered out.

On Claude Platform, the outcome of a check is shown in the Claude Console's **Encryption keys** list. Clicking **Verify** next to the key displays **Connected** when the check passes and **Connection failed** when it does not.